Screenshots of PDFs, slides, tables, and figures are content-rich images that can be embedded together with interleaved text. Voyage AI's older multimodal model for such input is `voyage-multimodal-3`, the predecessor of `voyage-multimodal-3.5`. Its output is always 1024 dimensions, its context covers 32,000 tokens, and the method for calling it is `multimodal_embed()`.